**Stopping local services that forward traffic**

A service listening locally on a Claude Code runner's Linux VM stays reachable to the runner's user in most cases, so any such service that forwards traffic has to be shut down. The firewall won't cover it for you. A resolver on port 53 is refused, yet other local listeners are let through by `oif "lo" accept`, with loopback SSH on port 22 as the one other rejection. That behavior comes from the nftables runner egress rule used with the self-hosted Agent Proxy, which is in public beta.